**Q: Beginner question: if Claude changes directory in one bash tool call, will the next call still be in that folder?**

It will if your application runs both commands in the same long-lived bash process. The bash tool (`bash_20250124`) on the Claude API is a client tool, so the shell and its state live on your side, and maintaining them between turns is your application's job. Keep one persistent session so that the working directory and environment variables carry over from command to command. Consider this Python list, run in order in a single session:

```python
commands = [
    "cd /tmp",
    "echo 'Hello' > test.txt",
    "cat test.txt",
]
```

The first command moves to `/tmp`, the second writes `test.txt` there, and the third still runs in `/tmp`, where it finds the file.